Copying an identifier by hand between two scripts is the slowest part of opening a new environment at a dog-walking scheduler. One script makes the space in the Anthropic organization, then someone looks up its ID and feeds it to a second script that lets a developer in.

With the Admin API the lookup is unnecessary, because creating a workspace returns an object that carries its `id`. The two steps join into one Python script:

```python
ws = client.beta.organization.workspaces.create(name="Production")
client.beta.organization.workspaces.members.add(
    ws.id, user_id="user_...", workspace_role="workspace_developer"
)
```

`ws.id` is the first argument of the add call. `user_id` names the person by a `user_...` ID, and `workspace_role` sets the role inside that workspace, here `"workspace_developer"`. Both calls are in SDK releases from August 26, 2026 on, under `client.beta.organization`.